**Design note: planning the lifetime of a Claude Mythos 5 integration**

*Background.* Our defensive security service runs on Claude Mythos 5 (`claude-mythos-5` on the Claude API). Claude Mythos 5 and Claude Fable 5 are one model with matching specifications and pricing. The Mythos name marks the offering for defensive cybersecurity work, which Anthropic calls the most capable model for cybersecurity and biology research.

*Timeline.* Claude Mythos 5 shipped on June 9, 2026 and is currently Active (verification required). Anthropic will not retire it before June 9, 2027. We treat that date as the end of the committed period and want a tested replacement ready by then.

*Successor.* The current Mythos model is Claude Mythos 5.2. Anthropic provides a guide for migrating from Claude Mythos 5 to Claude Mythos 5.2, and our migration work starts by reading it.

*Cost model impact.* Our estimator prices prompt cache reads at 10% of base input, which holds for Claude Mythos 5 but not for its successor. Claude Mythos 5.2 reads cost 2.5% of base input price, as they do on Claude Fable 5.2, Claude Fable 5.1 and Claude Mythos 5.1. A third tier of 5% applies to Claude Opus 5.6, Claude Opus 5.5, Claude Sonnet 5.6 and Claude Sonnet 5.5. The estimator will look up the percentage per model.

*Knowledge recency.* Claude Mythos 5 has a training data cutoff of January 2026. Its reliable knowledge cutoff, the point through which its knowledge is broadest and most trustworthy, is also January 2026. Until we migrate, the service will supply newer advisories in the prompt instead of counting on the model to know them.